Kenji builds dashboards for a shipping startup. He is adding a detail panel for the outside sign-in services the company has registered with Anthropic, and before naming his data model he wants to know what kind of thing the API sends back.

The Claude API's Get Federation Issuer endpoint, `GET /v1/organizations/federation_issuers/{federation_issuer_id}`, returns a `FederationIssuer` object. That object represents a registered external OIDC identity provider, one the organization trusts for the RFC 7523 jwt-bearer grant. One request with one `fdis_...` ID yields one such object, and in the example response its `type` field reads `"federation_issuer"`.

Kenji names his model after `FederationIssuer` and labels the panel as an identity provider record. His backend calls the endpoint with an OAuth access token carrying the `org:admin` scope, because Admin API keys are not accepted there.